**One wrapper per part, named for its contents**

When you want Claude to tell the parts of a prompt apart, give every part a separate wrapper and choose a name that describes what the wrapper holds. A shop's current returns text goes inside something called `<new_policy>`, and the earlier text inside something called `<old_policy>`. This is the basic rule for structuring a Claude Platform prompt with XML tags, which are labels written in angle brackets.